`caching`, an object-or-null field that defaults to `null` (off), enables prompt caching for the transcript the advisor model reads across its calls in one conversation. It belongs to the beta advisor tool in the Claude Messages API, through which an executor model consults a stronger one. Its `type` is `"ephemeral"` and its `ttl` is `"5m"` or `"1h"`. It marks no breakpoint the way `cache_control` on a content block does; it is a toggle, and boundary placement is the server's decision.

```json
{
  "type": "advisor_20260301",
  "name": "advisor",
  "model": "claude-opus-5-6",
  "caching": {"type": "ephemeral", "ttl": "5m"}
}
```